Lena edits product copy for an outdoor apparel company. A written style guide exists, and she and a colleague read each piece against it by hand. Her manager asks where this puts them if the company starts using AI.

In Anthropic's Enterprise AI Transformation Guide for Retail, the readiness matrix covers this under brand and content governance. The lowest level, "Building foundation" (1-2), has no style guides and an inconsistent voice. The middle level, "Growing capability" (3-4), has existing guidelines and manual review processes. The highest, "Transformation ready" (5-6), has automated brand compliance and AI trained on the brand's voice.

Lena's team has guidelines and reviews manually, so she reports a 3 or 4. The number counts as one of eight dimension scores that together set the company's recommended transformation path.